**We call Amazon Bedrock through `bedrock-mantle`. What do I put in for the new Haiku, and how can I tell whether it's offered in our region?**

Use `anthropic.claude-haiku-5-5`. On the `bedrock-mantle` endpoint that ID identifies Claude Haiku 5.5, and it takes the place of `anthropic.claude-haiku-4-5`, the ID for Claude Haiku 4.5. Take care when copying from a teammate's config, because the `bedrock-runtime` endpoint writes the model as `global.anthropic.claude-haiku-5-5`.

For regions, go to [AWS's model card for Claude Haiku 5.5](https://docs.aws.amazon.com/bedrock/latest/userguide/model-card-anthropic-claude-haiku-5-5.html). It shows where each Amazon Bedrock endpoint serves the model, so look up `bedrock-mantle` specifically before you change the ID in a given region.